When a user has something to say in the middle of a long-running tool call, the client doesn't need to hold the text until the session is idle. In a Claude Managed Agents session with async tools, a beta feature, the text can go out right away as a `user.message` event. That holds at `requires_action` too. A few cases remain in which the API rejects the message, so client code shouldn't assume that every send succeeds.